For a desktop music-library organizer written in Rust, a developer wants Claude to clean up messy track titles through the company's Azure account. She ran a plain `cargo add anthropic` and now wonders whether that is enough to reach Microsoft Foundry.

It is missing a flag. In Anthropic's Rust SDK, support for Claude in Microsoft Foundry comes from the `foundry` Cargo feature, an optional part of the crate that is enabled when the dependency is added. The setup also brings in `tokio` with two features:

```bash
cargo add anthropic --features foundry
cargo add tokio --features macros,rt-multi-thread
```

Three more crates are needed if the organizer authenticates with Microsoft Entra ID. One command adds `anyhow` and the Azure crates, including the Azure Identity library:

```bash
cargo add anyhow azure_core azure_identity
```

Without Entra ID authentication, the first two commands complete the install.